The team behind a language-tutoring app has agreed on one point: nobody will hand-write the code that calls the model, runs a tool and repeats. What remains open is whether the agent lives in a program they run or somewhere they don't have to host.

Both the Claude Agent SDK and Claude Managed Agents spare developers from writing that cycle, known as the agent loop. The difference is where it runs. With the Claude Agent SDK, the loop and tool execution run in a process the team operates. With Claude Managed Agents, Anthropic hosts the loop, and it hosts tool execution and the runtime too. If the team wants to operate the process itself, it should pick the Agent SDK. If it wants to offload the most to Anthropic, Managed Agents is the choice. On the third path, the Messages API, the team would write the loop itself.